**Once a trip is booked, my travel agent app shouldn't be able to book again. I planned to filter `book_flight` out of `tools` on the next call. Any downside?**

A big one if you use prompt caching. In a Claude Messages API request, `tools` comes first in the cached prefix, so any edit to it invalidates the cache for the entire conversation.

Leave the array unchanged and append a system message containing a `tool_removal` block:

```json
{
  "role": "system",
  "content": [
    {
      "type": "tool_removal",
      "tool": {"type": "tool_reference", "name": "book_flight"}
    }
  ]
}
```

The tool is withdrawn from that point onward. This feature, mid-conversation tool changes, is in beta on the models that support mid-conversation system messages, such as `claude-opus-5-6`. It needs a beta header, either `inline-tools-2026-09-15` or `mid-conversation-tool-changes-2026-07-01` depending on your platform. Send the former where both are accepted.